`ALLOWED_HOSTS` lists `example.com` and `iana.org` in Anthropic's example URL check for Claude's beta browser toolset, a sample that is not a production policy. A `navigate` URL passes when its host equals a listed name or ends with a dot plus that name, and its scheme is `http` or `https`. `about:blank`, compared case-insensitively, is the one exception. Python parses with `urlsplit` and returns `False` on `ValueError`, and TypeScript parses with `URL.parse`. Below, `parts` is the `urlsplit` result.

```python
ALLOWED_HOSTS = ("example.com", "iana.org")

host = parts.hostname or ""
listed = any(host == name or host.endswith(f".{name}") for name in ALLOWED_HOSTS)
return parts.scheme in ("http", "https") and listed
```